**Q: My understanding is that 1080p screenshots are too large for Opus 4.6 but fine for Opus 4.7. Do I have that right, and what about 4K?**

That matches Anthropic's May 13, 2026 guidance on computer and browser use with Claude. On the Claude 4.6 family (Opus 4.6, Sonnet 4.6, Haiku 4.5), Anthropic advises avoiding 1920x1080 and above, because those sizes exceed the 1.15-megapixel limit and are silently downscaled by the API. Claude Opus 4.7 has a higher ceiling of 3.75 MP, so both 1080p and 1440p are within its budget. Native 4K is a different matter: even on Opus 4.7, Anthropic says to avoid sending it without downscaling first.